Rerunning the Python notebook from the Claude Cookbook's Text to SQL guide (September 23, 2024) does not embed the database schema a second time. The embeddings, vectors produced by VoyageAI's `voyage-2` model for each schema column, are saved to `./data/vector_db.pkl` and loaded again when the guide's vector store class is instantiated. Schema embedding happens only if nothing was loaded, a condition that the notebook checks with `if not vectordb.embeddings:`.

```python
class VectorDB:
    def __init__(self, db_path="./data/vector_db.pkl"):
        self.client = voyageai.Client(api_key=os.getenv("VOYAGE_API_KEY"))
        self.db_path = db_path
        self.load_db()
```